Architecture firms buy a drafting plugin whose maker fronts all Claude costs and reconciles them in a spreadsheet. Some firms would rather pay for their own usage, one asks whether the plugin can come with Enterprise Frontier Safeguards, and the maker holds priority capacity that it wants its requests to use.

Linked billing, a Messages API feature, lets customers pay for the Claude usage in your product through their own Claude organization.

Enterprise Frontier Safeguards provides Zero Data Retention for eligible organizations using Claude's most capable models. Enterprise Frontier Safeguards for customer traffic, also a Messages API feature, lets a company offer it onward, with two conditions: the company must be approved and the customer must be eligible.

The capacity question is separate. Service tiers, a platform feature, let a request use your organization's Priority Tier capacity.